A subtitle-translation tool calls Claude from PHP in a dozen places, through a provider that cannot reroute declined requests on its servers. The developer does not want to paste retry logic around every call.

The Anthropic PHP SDK lets the retry be configured on the client. `RefusalFallbackMiddleware`, from `Anthropic\Lib\Middleware`, retries refused `->beta->messages` calls on a fallback model. It goes in the `middleware` list of the client's `requestOptions`:

```php
requestOptions: ['middleware' => [new RefusalFallbackMiddleware([['model' => 'claude-opus-4-8']])]]
```

The constructor takes a list of arrays, each with a `model` key. That value must be written as the provider's own model ID for the fallback model, so the developer replaces `claude-opus-4-8` if the provider spells it differently. Each conversation also passes one `new BetaFallbackState()` as `requestOptions: ['fallbackState' => $state]`. `MantleClient` and `Foundry\Client` need a hand-written retry instead.